A token limit and a set of stop sequences both survive the port from Text Completions to the Messages API, which the `anthropic` Python SDK 1.x requires, but only one keeps its name. Stop sequences are still passed as `stop_sequences=`. The limit is renamed: a `client.completions.create()` call with `max_tokens_to_sample=256` becomes a `client.messages.create()` call with `max_tokens=256`.